Turning off a single member tool for a Claude browser agent is done in the `configs` field of the toolset's entry in `tools`. That entry takes no `name`, just like the computer use toolset entry, so the basic declaration is short:

```json
{
  "tools": [{ "type": "browser_toolset_20260801" }]
}
```

The type string `browser_toolset_20260801` identifies the browser use toolset in the Claude API.